**Q: We're planning an app that responds to users and adapts to what each person likes. Which Claude capabilities matter most for that? Tool use and image input?**

Look at question answering and text analysis first. The Claude Cookbook RAG guide of July 2, 2024, recorded on older Claude 3 models, names those two as the key enablers for building interactive systems and personalizing user experiences. Text analysis here includes sentiment analysis and understanding preferences. Multimodal input and tool use (function calling) are real Claude capabilities as well, but they aren't the pair highlighted for this purpose. In the guide's evaluation, the Claude 3.5 Sonnet judge marked an answer incorrect for naming them instead.